An Enterprise Admin API key carries scopes, and those scopes determine what the key is allowed to do in a Claude Enterprise organization. Which scopes a person can put on a key depends on their role. The primary owner can select any scope. An organization owner is limited to Compliance API scopes, and only on a key for their own organization. Any other scope or key has to be requested from the primary owner.